**I added a few `System.out.println()` calls to debug my Java MCP server, which runs over STDIO, and now it's broken. Surely a print statement is harmless?**

On a STDIO-based Model Context Protocol (MCP) server it is not harmless. Both `System.out.println()` and `System.out.print()` write to standard output (stdout), and anything written to stdout corrupts the JSON-RPC messages and breaks the server. Remove every such call from a Java STDIO server:

```java
// Never in a STDIO-based MCP server
System.out.println("Processing request");
System.out.print("Processing request");
```

For debug output, switch to a logging library that writes to stderr or to files. The ban is specific to STDIO: an HTTP-based MCP server can log to standard output.